# Escalation guide: who can clear an access failure in the Claude Tag API

The Claude Tag API is in beta and is open to Claude Enterprise organizations only. When a request is refused, the status and the field `error.details.error_code` show whether you can fix the problem yourself or need someone else.

**You can fix it in the request**

Every call needs two headers:

```text
x-api-key: <Enterprise Admin API key>
anthropic-beta: experimental-claude-tag-2026-10-21
```

- Leaving out `x-api-key`, or sending a key that the API doesn't recognize, produces `401`.
- Leaving out the beta header produces `404` on every endpoint.

**You can fix it by moving the caller**

A `403` with no error code can mean that the request came from a Claude sandbox with restricted network access. Run the call from outside the sandbox.

**You may need a different key**

A `403` with an error code has one of three causes: the kind of key, the scopes on the key, or a change that your organization can't make. The code says which. With `organization_level_scoped_api_key_required`, ask your primary owner for an Enterprise Admin API key that belongs to the organization as a whole. With `api_key_scope_missing`, use a key that has `read:claude_tag` for reads or `write:claude_tag` for changes.

**You need to confirm the organization's type**

If the beta header is correct and every endpoint still answers `404`, the API isn't enabled for your organization. Verify that it is a Claude Enterprise organization.

**You need the Anthropic account team**

Organizations that use a customer-managed encryption key (CMEK) can receive a `403` without a code on any request for the repositories, plugins, credentials or domain entries of a Claude Tag Bundle. Reads are affected as well as changes. Ask the account team which restrictions on Bundle changes apply to your organization.